How was Claude Sonnet 4.5 first presented to Amazon Bedrock customers? AWS wrote about the model becoming available on Bedrock on its own blog. A reader tracing that introduction should look for the headline "Introducing Claude Sonnet 4.5 in Amazon Bedrock". The post can be opened directly at https://aws.amazon.com/blogs/aws/introducing-claude-sonnet-4-5-in-amazon-bedrock-anthropics-most-intelligent-model-best-for-coding-and-complex-agents/.